A genealogy site's agent indexes scanned parish registers, and one step can run silently for a long stretch. The Python script that follows it reaches the end of its `for` loop with no final reply, so the developer assumes that the job died.

The job may still be running. A self-hosted Claude Managed Agents server can close a session's event stream after 10 minutes with no events, even while the agent works. A simple loop over `client.beta.sessions.events.stream(session_id)` in the Python SDK doesn't reconnect after that.

A closed stream therefore doesn't show that the turn ended. The developer can check the session's status in the server's console or with `ant beta:sessions connect`, and the script needs its own reconnection logic. That logic must allow for the gap, because a newly opened stream delivers only the events that come after it opens.